A commit that failed its security scan can end up with a passing required check, for instance after a re-run, a manual run, or a second pull request sharing the same head. Three workflow habits help prevent this in GitHub Actions: step names are never built from pull request text, pull requests run a single copy of the scan job, and `schedule:` and `workflow_dispatch:` live in a separate workflow with a differently named job. This advice comes from `CI.md`, the GitHub Actions guide for the Claude Security plugin for Claude Code.